People who use Claude every day keep asking a podcast-hosting service why they must invent yet another password to open an account. The developer would like them to reuse the account they already have, without his server ever handling their Claude login details.

Sign in with Claude, currently a Beta Service on Claude Platform, does this. It adds Claude as a sign-in option, so Claude users can sign up or sign in with their Claude account. They can start from two places: the service's connector in Claude, or its own app or website.

What reaches the podcast service is limited to what each person approves, such as a name and an email address. The user's Claude credentials are never passed to the developer.